Code that switches between Claude models can't assume that one request setup fits them all. Whether a model can run without thinking is something to look up through the Models API, and whether it writes progress updates depends on the model too. These per-model differences fall under the Claude API's thinking configuration. The same feature has display options, which carry beta headers and have their own streaming behavior. Anthropic describes the configuration for each model at `https://platform.claude.com/docs/en/build-with-claude/thinking.md`.